**Q: Our research assistant runs on the Claude API with a long cached system prompt. Product wants web fetch added only when the user pastes a link, and dropped again afterward. What will that do to caching?**

Each switch will invalidate your system cache and your messages cache. That holds in both directions: turning the web fetch tool on does it, and turning it off does it again. Web search behaves identically when toggled.

In your design, the long system prompt and the conversation so far would stop being read from cache on the turn with the link, and again on the turn where web fetch is removed. If cache hits matter to you, keep web fetch in one state, enabled or disabled, for the whole conversation instead of flipping it per message.